**Getting the keys to verify a Managed Agents grant's signature**

Verifying the signature on a workload authorization grant, the JWT that Anthropic signs for a Claude Managed Agents agent, requires the customer issuer's keys. Fetch nothing until `iss` matches an issuer URL already stored for a customer. After that match, your authorization server requests `/.well-known/openid-configuration` beneath the issuer URL and confirms that the `issuer` value there is the same URL. The keys are then at the address in `jwks_uri`. This flow is in beta and offered on request.